**Q: Just curious before I try it: if I hand Claude a GEO accession through the nextflow-development skill, is it supposed to pull everything down and pick a pipeline by itself?**

No. The `nextflow-development` skill, in the Bio-Research plugin of Anthropic's knowledge-work-plugins repository, places a decision point right after the study information is fetched with a command like this one:

```bash
python scripts/sra_geo_fetch.py info GSE110004
```

At that point the skill instructs Claude to confirm two things with you. One is which subset of samples to download, a question that applies if the study has multiple data types. The other is the suggested genome and nf-core pipeline. The workflow then continues to Step 1, the environment check.